**Collecting Claude Code metrics with Prometheus and OpenTelemetry**

Anyone looking for a Prometheus and OpenTelemetry configuration to collect metrics on Claude Code usage can find one in three files: `otel-collector-config.yaml`, `prometheus.yml` and `docker-compose.yml`. Together they are listed as the Docker Compose and metrics collection setup. They belong to the repository anthropics/claude-code-monitoring-guide, home of the Claude Code ROI Measurement Guide, which covers return on investment (ROI) and describes this telemetry configuration as complete.